**`process_large_pdf`**

`process_large_pdf(pdf_path, chunk_size=10)` is the memory management example in the pdf skill reference of the research agent in Anthropic's claude-agent-sdk-demos repository. The Python function opens the file with `PdfReader` and steps through the pages in blocks of `chunk_size`, using `min` so that the last block stops at the page total. Each block's pages go into a new `PdfWriter`, which writes its own chunk PDF.

```python
def process_large_pdf(pdf_path, chunk_size=10):
    reader = PdfReader(pdf_path)
    total_pages = len(reader.pages)

    for start_idx in range(0, total_pages, chunk_size):
        end_idx = min(start_idx + chunk_size, total_pages)
        writer = PdfWriter()

        for i in range(start_idx, end_idx):
            writer.add_page(reader.pages[i])

        with open(f"chunk_{start_idx//chunk_size}.pdf", "wb") as output:
            writer.write(output)
```